Raj reads any install command before letting it run. A Claude Code plugin he uses has a marketplace-declared install command that just changed, and he wants to approve exactly the text he reviewed instead of passing a blanket yes.

On Claude Code v2.1.271 or later, `claude plugin update` offers `--accept-command <sha256>` in place of `-y`; the two can't be combined. First he runs with `--json`. When that run displays the command without running it, the `failed` result includes a `shownCommand` object with the command and its `sha256`. He then passes that value back:

```bash
claude plugin update builder@my-marketplace --json
claude plugin update builder@my-marketplace --accept-command <sha256>
```

The flag has no effect inside a Claude Code session, so Raj uses his own terminal. The hash covers exactly that command, plugin, and marketplace catalog. If any changed, Claude Code rejects it and shows the command again.